Priya runs IT for a mid-sized law firm and wants Claude in every attorney's inbox. She deployed the add-in from Microsoft's store through the Microsoft 365 Admin Center, waited three days, and still hears that nobody sees it.

Claude for Outlook, the add-in that brings Claude into the Outlook inbox and calendar, has a second deployment route for this case. When deploying from the store does not work for an organization, an IT administrator can upload the add-in's manifest file directly. The manifest is an XML file at this address:

```
https://pivot.claude.ai/manifest-outlook.xml
```

Priya downloads it and saves it to a secure location. She then uploads it under Settings, Integrated apps in the Microsoft 365 Admin Center, assigns people, finishes the deployment, and completes the Microsoft Graph admin consent step so that users are not prompted individually.